Showing a growing transcript from a browser microphone takes a workaround with Zoom Scribe, because the API works on files rather than on a long-lived stream. The browser records with `MediaRecorder` and flushes short chunks to a backend. Each chunk goes through the async fast-mode wrapper, results are polled by request ID, and the returned text is appended in order. The partner-built Zoom plugin in anthropics/knowledge-work-plugins calls this pseudo-streaming in its Scribe skill, and cautions that it is not the preferred production design for live audio capture.